**Questions and Answers on the Filevine Plugin in the Claude Marketplace**

*Where is the plugin listed, and what is it for?*

The address is claude.com/marketplace/plugins/filevine-api. The listing says that the plugin links Claude with Filevine through the Filevine API, so that Claude can securely access Filevine data and functionality and work with them. The integration goes by the name Filevine API Connector.

*Can the connector delete anything?*

Among its listed tools, three carry a delete prefix. `delete_fv_app_tasks` names tasks. The other two, `delete_Collections_TaskflowButtons` and `delete_Projects_Forms_TaskflowButtons`, name Taskflow buttons.

*Are there tools that retrieve Taskflow buttons too?*

Yes. Alongside the delete tools, the listing includes `get_Projects_Collections_TaskflowButtons` and `get_Projects_Forms_TaskflowButtons`.

*What is available for deadlines and appointments?*

Deadline calculations are covered by `get_deadlines_timely_calculations`, and appointments by `get_fv_app_Appointments`. The deadline tool's name lacks the `fv_app` segment that the appointments tool carries.

*Which tools deal with documents, folders and notes?*

Nine listed names fall into this group. The document tools are `get_fv_app_DocumentSearch`, `get_fv_app_DocumentSeries`, `get_fv_app_Documents` and `get_fv_app_Documents_2`. Folders are served by `get_fv_app_Folders`, `get_fv_app_Folders_2`, `get_fv_app_Folders_children` and `get_fv_app_Folders_list`. Notes have `get_fv_app_Notes`. All nine begin with `get_`.